**Confused here: sandboxing is enabled, yet Claude Code edited a file outside my project folder. Shouldn't the sandbox have stopped that?**

Check how the change was made. Claude can read and change files without any shell command, using built-in tools such as Read, Edit, and Write. Claude Code runs those tools itself, so Bash sandboxing, which limits shell commands, doesn't apply to them. Your permission rules and permission mode decide which files they can read or change, and that's where you control them.

A shell command is treated differently. If Claude changes a file with something like `sed`, that command runs in the sandbox by default, where a write outside the starting folder or Claude Code's temporary folder can fail.